**Changing a setting halfway through a conversation**

A code-review bot builds each request from a config file. Someone edits the file while a long review is running, and the next turn fails with a 400 error that lists some field names.

The bot uses message threads, in beta on the Messages API with the header `message-threads-2026-08-12`, where later turns send only new messages. A thread stores a fingerprint of its fixed fields, the request fields that must stay the same for that thread, and checks later requests against it. When one differs from the stored value, the API returns 400 with `error_code` `thread_fingerprint_mismatch`. The error message names the fields that differ.

If the edit was accidental, send the original values again. If it was intended, start a new thread: send the full conversation with `"thread": {"type": "create"}` and the new value.